**When a Data retention save stops or the setting is missing**

An entire save on a Claude Platform workspace's Data retention page can stop because Anthropic refused the customer-owned bucket chosen for Transcripts and Safety Cases. Anthropic verifies at save time that the bucket is set up for those files. A separate problem is having no place to choose such a bucket, even with the **Enterprise Frontier Safeguards** card selected; take that to your Anthropic account team. Both cases concern the Claude Console setting **Safety Case and Transcript storage**, part of the Enterprise Frontier Safeguards (EFS) beta.